# Briefing: Citation Rules for Earnings Updates

**Subject.** The file best-practices.md belongs to the earnings-analysis skill of the earnings-reviewer agent plugin in Anthropic's GitHub repository anthropics/financial-services. Alongside example headlines, tips and common mistakes, it supplies quality control checklists for quarterly earnings update reports. Its citations checklist is marked mandatory, and the hyperlink items within it are marked critical.

**General standard.** Every number needs a source. A figure's citation gives a specific document name and date, a table's citation references a document, and page or slide numbers are added where applicable. A management quote is attributed to a named speaker and to the document it comes from.

**Beat or miss.** The comparison with expectations cites where the consensus came from, for example Bloomberg or FactSet, and carries an "as of" date at the pre-earnings close. The company's own reported results point to the earnings release or 10-Q.

**Guidance.** Two citations are needed, both hyperlinked. The current guidance goes to the earnings call transcript or release, and the prior guidance goes to the previous quarter's materials.

**Links.** In the Word report, every URL must be a clickable hyperlink, blue and underlined, with meaningful display text. Links are tested so that Ctrl+Click opens the correct page, and no raw URL appears anywhere. SEC filings link to the EDGAR viewer.

**Closing list.** A "Sources & References" section ends the report. It lists all earnings materials with dates, includes prior period references, and names the consensus data sources even when subscription data has no link.